Preparing a seminar on how AI companies talk about themselves, a business school lecturer wants footage of Anthropic's own people speaking at one of the company's events, and she hopes to find Dario Amodei and Daniela Amodei on the same stage.

Two sessions from Code with Claude San Francisco, held on May 6, 2026, fit her request. The first is the opening keynote, given entirely by Anthropic staff: Ami Vora, Dianne Penn, Angela Jiang, Katelyn Lesse, Cat Wu and Boris Cherny. The second is "A conversation with Dario Amodei & Daniela Amodei," in which Anthropic's Ami Vora also took part, making her a speaker in both. Each session appears among the recordings at claude.com/code-with-claude/san-francisco, so the lecturer can look for them there by title and assign them to her students.